IP allowlist endpoints in the Claude Admin API are in beta and are available to both organization types, Claude Console (Claude Platform) and Claude Enterprise (claude.ai). The endpoints for workspaces, API keys and rate limits have narrower availability: a Claude Console organization can call them, while a Claude Enterprise organization cannot. All of these endpoints sit under `https://api.anthropic.com/v1/organizations/`, and each organization type authenticates with a different Admin API key.